**The `growth-pulse` skill**

`growth-pulse` belongs to the Claude Small Business plugin, available on Pro, Max, Ultra, Team and Enterprise plans. The skill produces one page on growth covering sales by channel, marketing results, customer reviews and three actions for the week. By default it reads from Gmail, HubSpot, Intuit Mailchimp, Intuit QuickBooks, PayPal, Shopify, Slack, Square, Stripe and TikTok Ads; customizing the plugin can point it at other tools.